**Q: Our Okta issuer ends in `/oauth2/default`. How do I get email and group claims into Claude apps gateway?**

An issuer such as `https://example.okta.com/oauth2/default` is an Okta custom authorization server, and the change happens on that server. Configure it to return `email` in the id_token, and `groups` too if you want group claims, which are optional. In the gateway's `gateway.yaml`, the issuer looks like this:

```yaml
oidc:
  issuer: https://example.okta.com/oauth2/default
```

Don't confuse this with the Okta org authorization server, whose issuer looks like `https://example.okta.com`. That server's id_token can omit `email` and `groups`, so the gateway is set up with `oidc.userinfo_fallback: true` for it.